**Q: Checking my memory: the document-critique playground puts the document on the left, the feedback on the right, and the prompt along the bottom. Correct?**

Correct. The document-critique template, part of the playground plugin in Anthropic's claude-plugins-official repository, describes a single-file HTML review tool with three areas. On the left is the document content, shown with line numbers and suggestion highlighting. On the right is the suggestions panel, a filterable list that offers Approve, Reject and Comment. Across the bottom is the prompt output area, which covers approved and commented items and has a Copy Prompt button for taking the generated prompt back into Claude.